**Scopes for fetching and deleting claude.ai content**

*I've used the Activity Feed with a Console Admin API key for a while. Now I want to retrieve chats, files, and projects from claude.ai and delete some of them. Can the same key do it?*

No, you need a Compliance Access Key. In Anthropic's Compliance API, a Console Admin API key works only with the Activity Feed and Safety Cases. Primary owners and organization owners create Compliance Access Keys on the API settings page in claude.ai, found at **API** under **Organization settings**.

Reading and deleting use separate scopes:

* `read:compliance_user_data` retrieves claude.ai chats, files, and projects.
* `delete:compliance_user_data` deletes them.

A call that exceeds the key's scopes returns a 403 whose message begins with `Missing required scopes.`